**Code review: schema enforcement in a CMEK organization**

*A teammate's pull request for Claude Mythos 5.2 adds `output_config.format`. Our organization uses CMEK. Approve it?*

Ask for a change. In an organization with customer-managed encryption keys (CMEK), structured outputs aren't available for Claude Mythos 5.2 or Claude Fable 5.2, the same as for Claude Fable 5.1. The term covers two features: JSON outputs, requested with `output_config.format`, and strict tool use, requested with `strict: true`.

The pull request should drop `output_config.format`, and it's worth searching the tool definitions for `strict: true` and removing that as well. The application then has to validate the model's output in its own code. This restriction is tied to CMEK, so it concerns requests made in an organization that uses those keys.